**How do I get rid of an external key config my organization doesn't use anymore?**

Use the Delete External Key endpoint of the Claude API, which is part of the beta organization API. Send `DELETE /v1/organizations/external_keys/{external_key_id}`, putting the ID of the config in the path:

```bash
curl https://api.anthropic.com/v1/organizations/external_keys/$EXTERNAL_KEY_ID \
    -X DELETE \
    -H 'anthropic-version: 2026-10-21' \
    -H "Authorization: Bearer $ANTHROPIC_API_KEY"
```

One condition applies before the call can succeed: the Claude API rejects the request if any workspace still references that external key config. If one of your workspaces is still pointing at it, the delete will not go through until that reference is gone.